A medical writer at a university hospital supplied her department's own protocol layout early in the project. Days later she wonders how the final sections will follow it. In Step 4 of the clinical-trial-protocol skill, in Anthropic's anthropics/healthcare repository, Claude reads two fields from `waypoints/intervention_metadata.json`. The `protocol_template` field holds the path to the template file, which is either `assets/[name].md` or a path the user provided. Claude reads the file at that path, focusing on Sections 8-11. The second field, `template_source`, is either `"directory"` or `"user_provided"`, and it exists for logging/debugging only. For her project, `template_source` records that she supplied the template, while `protocol_template` is the field that points Claude to her file.